Writing Code of Conduct policy and handling a specific incident are separate jobs in the Model Context Protocol (MCP) project. Taking in a report, looking into it, and ruling on it fall to whoever performs incident handling. After the reporting and handling path has been formalised, that body will pass along trends in aggregated, anonymised form so that policy can be revised. The recipient of those trend reports, which stays out of individual cases, is the Governance Working Group.